HTTP status 403 on a Claude API request to update an API key is tied to two endpoint-specific codes. Reading `error.details.error_code` from the response body of the `POST /v1/organizations/api_keys/{api_key_id}` call shows which applies: `sandbox_egress_restricted` or `api_key_requester_unconfirmed`. Both are listed for Update API Key, which can also return the general HTTP errors that apply to any method.